Replit's MCP (Model Context Protocol) server, listed as the Replit plugin in the Claude marketplace, lets users build and manage applications from Claude in natural language. Its listing gives two technical details about connecting to it. For authentication the server supports OAuth 2.0, and for transport, meaning how messages are carried, it supports Streamable HTTP. The listing adds that the server integrates with Replit's cloud development platform.